Hannah is the Primary Owner of a publishing house's Claude Enterprise organization. She wants her colleague Idris to decide how often staff must sign in again, and she assumes she has to make him an Owner first.

That step isn't needed. On Enterprise plans, Claude's session security settings are open to three groups: Owners, Primary Owners, and members with a custom role in which the Identity & Access permission is set to "Can manage." If Idris holds such a custom role, he can configure Shortened session length, the control that sets a maximum session length for all users in the organization.

The feature is also available to Console Admins. If the publisher's developers work in a Console account, the person who configures the setting there logs in to that account as an Admin.